**`environment_variable`: a placeholder inside, the real key on the way out**

`environment_variable` is the credential type in Claude Managed Agents for API keys that a job uses. The sandbox, the container in which the agent's tools execute, sees a placeholder where the key would be. The actual value is substituted at egress, meaning at the point where the request leaves the sandbox for the outside service. Collect these keys at session setup, together with MCP server credentials and repo mount tokens.